The Intuit QuickBooks Plugin is a listing in the Claude marketplace on claude.com that brings everyday QuickBooks Online bookkeeping and accounting work into Claude. Its listing summarizes the plugin with four jobs: categorizing bank transactions, reconciling accounts, sending invoices and running reports, all carried out with QuickBooks from within Claude.